Every time someone fills in his quote request form, a landscaper handles the follow-up himself. He wants the next steps to start on their own when a request arrives.

In the Paperform plugin for Claude, the build-a-workflow skill covers this. It builds a Stepper workflow, meaning a set of steps that acts on a trigger. The plugin's listing names four kinds of trigger: a new form submission, a schedule, a webhook or an app event. His case is the first one, since the thing that should set the steps going is a new submission.

He describes the trigger and what should follow. The skill builds the Stepper workflow, tests its steps, and publishes it after confirmation. Had he wanted something to run at set times instead, the schedule trigger would apply.